**Q: I thought Claude Code was terminal-only and needed a Claude subscription. My login is an Anthropic Console account. Am I stuck?**

You aren't, and both assumptions need adjusting. Claude Code runs on several surfaces, meaning places where you can use it: the terminal CLI, IDE extensions for VS Code and JetBrains, a desktop app, and the web. Every one of these works with a Claude subscription.

Three of them accept more than that. The Terminal CLI, VS Code, and JetBrains also support an Anthropic Console account and third-party providers. With a Console account, pick the CLI, the VS Code extension, or the JetBrains plugin. With a Claude subscription, you can choose any surface, including the desktop app and the web.